Custom Universe, a 3D scene engine from the Claude Opus 4.8 Build Day hackathon, is aimed at robotics labs, which need large volumes of synthetic data to train robots for specific tasks and settings. A lab can scan a machine from a factory floor, drop it into a scene and generate data to fine-tune a robotics model for that exact environment. Such setups usually mean hiring physicists and engineers for physics and collision geometry, while Custom Universe lets users arrange a scene by dragging objects. As of June 2026, the team planned to add precise placement, like nudging an object 30 centimeters across a kitchen counter.